IHME GBD is a connector listed in the Claude marketplace at claude.com/marketplace/plugins/ihme-gbd. Once it is added to Claude, a user can ask questions about the Global Burden of Disease (GBD) study from the Institute for Health Metrics and Evaluation (IHME). Its subject matter is causes of death, disease burden and risk factors worldwide, and a question can concern any country, region, cause or risk factor.